To build a monthly dashboard of how customers use the company's Zoom Virtual Agent (ZVA), a data analyst at an appliance maker wants engagements, queries, surveys, variables and transcripts. He asks which OAuth scopes, the permission strings paired with each endpoint, his reporting app needs. The granular OAuth scopes reference in the oauth skill of the partner-built Zoom plugin (anthropics/knowledge-work-plugins) lists five endpoints in its ZVA Report group:

```
Get ZVA engagements        zva:read:list_engagements:admin
Get ZVA query details      zva:read:list_queries:admin
Get ZVA Surveys            zva:read:list_surveys:admin
Get ZVA variable details   zva:read:list_variables:admin
Get ZVA transcripts        zva:read:list_transcripts:admin
```

All five are read scopes, and all are admin-only: no plain version without `:admin` is listed. The endpoint names say "Get", yet every scope uses a `list_` name, so query details map to `list_queries`.